About two million characters is the size that a single cited page has reached, according to the CAIS rules in Anthropic's Claude for Financial Advisors plugin, and a client may not pass that much along in full. The page arrives as an image: a JPEG held in an `image_base64` field, paired with a `page_num`, as one entry in a `pages` list. That structure is what the CAIS tool `render_citation_page` returns for the pages behind a CAISey citation.